# Code review: a Python summarizer for Claude project activities

This function summarizes activity objects that the Claude Compliance API returns in the `data` array of `GET /v1/compliance/activities`.

```python
def summarize(a):
    t = a.get("type")
    if t == "claude_project_sharing_updated":
        return a["audience"][0]["type"]
    if t == "claude_project_viewed":
        return "preview" if a["preview_only"] else "full"
    if t == "claude_project_file_uploaded":
        return a["filename"].lower()
```

**Sharing branch.** Indexing `audience[0]` fails on an empty array, which is a valid value meaning that the project is visible only to its creator. The array holds `"public"` entries and `"organization"` entries (visible to members of the owning organization), so the code should read all of them.

**View branch.** The boolean `preview_only` says whether only summary metadata was viewed instead of the full project. It is optional and nullable, so a missing key raises an error, and a null is wrongly reported as a full view.

**Upload branch.** A `claude_project_file_uploaded` activity has `claude_file_id` and `claude_project_id` as required strings, but `filename` may be absent or null. The same holds for `purview_sensitivity_labels` (Found, NotApplicable, Unreadable or NotChecked) and for `inference_hooks_not_checked_reason`, whose string values are `"circuit_breaker_tripped"`, `"failed_open"` and `"unspecified"`.

The revised version handles those cases:

```python
def summarize(a):
    t = a.get("type")
    if t == "claude_project_sharing_updated":
        return [e.get("type") for e in a["audience"]] or "creator only"
    if t == "claude_project_viewed":
        return {True: "preview", False: "full"}.get(a.get("preview_only"), "unknown")
    if t == "claude_project_file_uploaded":
        return (
            a.get("filename") or a["claude_file_id"],
            a.get("inference_hooks_not_checked_reason"),
        )
```